`internal-investigation` is a reference skill in the `employment-legal` plugin of Anthropic's claude-for-legal repository. It holds the detailed material for investigations: the detailed intake, the privilege-formation requirements, the sources checklist and the log templates. The `investigation-open` skill, which opens a new investigation matter, points to it and says to load it before doing substantive work.